# Four Serializer Conveniences That Break Leaf Hashes

Mapping an Activity Feed event onto a typed model is comfortable, but common serializer behavior changes the bytes you need when rebuilding a leaf of Anthropic's Access Transparency transparency log (beta). A leaf is the hashed record of one event, so any altered byte produces a different hash.

**Omitting nulls.** Versions `0x01` and `0x02` both require 11 top-level keys: `accessed_at`, `accessor_department`, `actor`, `created_at`, `id`, `organization_id`, `organization_uuid`, `reason_code`, `resource_details`, `type`, and `workspace_id`. One that arrives missing or `null` is written as `null`. A model that defaults absent strings to `""` is also wrong, since the empty string and `null` are different values.

**Default-constructing nested objects.** Many access events have no `resource_details`. The leaf then holds `"resource_details":null`. A struct that emits `{"id":null,"parent":null,"type":null}` fails. The same applies to a missing or `null` `actor`.

**Round-tripping every field.** Anything served outside the version's fixed set is ignored. `workspace_id` belongs in the leaf; `workspace_uuid` and `transparency_log_leaf_index` do not.

**Parsing dates.** Strings, `reason_code` and both timestamps included, are copied byte for byte. If you must re-render a timestamp, use RFC 3339 UTC with a `Z` suffix and follow each field's own precision rule:

| Fraction of a second | `created_at` | `accessed_at` |
| --- | --- | --- |
| None | `18:40:00Z` | `18:39:58Z` |
| 120 milliseconds | `18:40:00.120000Z` | `18:39:58.120Z` |

`created_at` has six fractional digits unless its microseconds are zero, in which case it has none. `accessed_at` takes whichever of zero, three, six, or nine digits is shortest while keeping its nanoseconds exact.